Early rounds of tuning a Claude-powered app against an eval tend to pay off, and later rounds of the same kind often do not. The reason is a shift in what causes the failures. At first the tuned artifact is missing content, so adding it helps. Later the leftover cases increasingly come from scoring, harness faults, poor organization or run-to-run noise. This is the built-in limit of the analyze -> apply -> run loop in `/claude-api hillclimb`, which assumes that the artifact under edit is responsible for every failure.